Organization settings > Tunnels in claude.ai, at https://claude.ai/admin-settings/tunnels, is where the response to a leaked Claude Enterprise MCP tunnel credential begins. From there an Owner opens the affected tunnel's page and starts work immediately. In this procedure, "Owner" means someone with either the Owner or the Primary Owner role. Any step that doesn't name the Owner belongs to the engineer who runs the tunnel stack.